Sunita leads a platform team whose business units reach Claude three different ways: directly, through AWS and through Google Cloud. She is writing one wrapper script that fetches an agent's history and wonders whether each route needs its own version and beta values.

For List Agent Versions, the beta Managed Agents endpoint `GET /v1/agents/{agent_id}/versions`, the example requests for the Claude API, Claude Platform on AWS and Google Cloud (Anthropic managed) all send the same two headers:

```bash
-H 'anthropic-version: 2026-10-21' \
-H 'anthropic-beta: managed-agents-2026-04-01'
```

Her wrapper can define these once. The base URL and authentication are what differ. The Claude API example uses a bearer API key, the AWS example uses SigV4 signing with a session token and an `anthropic-workspace-id` header, and the Google Cloud example uses a bearer token from `gcloud auth application-default print-access-token`.